**Q: I use a Mac at home and a Windows PC at the office. Is there a keyboard shortcut to bring up Claude in Excel, and is it the same on both?**

There is a shortcut on each platform, and the two differ by one key. To open Claude for Excel, the sidebar that lets Claude read and work on your workbook, press:

- **Mac:** Ctrl+Option+C
- **Windows:** Ctrl+Alt+C

Both start with Ctrl and end with C. The middle key is Option on a Mac and Alt on Windows. You need Claude for Excel installed first, from the Claude for Microsoft 365 listing on Microsoft AppSource, and it is available on all paid plans.